**Troubleshooting: a date tool for Claude returns its own argument**

**Applies to:** Python tool functions used with Claude on Amazon Bedrock. A tool function is code that your server runs when Claude requests it, and a JSON Schema describes that function to Claude.

**Symptom.** The current-time tool produces text that is not a timestamp, and no exception appears.

**Cause.** The function hands `date_format` to `strftime` unchecked:

```python
from datetime import datetime, timedelta

def get_current_datetime(date_format="%Y-%m-%d %H:%M:%S"):
    return datetime.now().strftime(date_format)
```

Calling it with the format `"lkajsflkajsfd"` gives back `"lkajsflkajsfd"`. The nonsense format triggers no error, so nothing signals that the call went wrong.

**Fix 1: fail with a useful message.** Claude will attempt a second call to a function after receiving an error from it, so the error should carry real information. One possible check:

```python
def get_current_datetime(date_format="%Y-%m-%d %H:%M:%S"):
    if "%" not in date_format:
        raise ValueError(
            "date_format must be a strftime format such as %Y-%m-%d %H:%M:%S"
        )
    return datetime.now().strftime(date_format)
```

With this check in place, the nonsense input produces an error that tells Claude what to send on the retry.

**Fix 2: improve the schema text.** Reread the description in the tool's JSON Schema. It should run about 3 to 4 sentences and cover what the tool does, when to use it and what it returns. Parameters need detailed descriptions of their own, so the entry for `date_format` should explain the kind of format string that the function expects and mention its default.